# Worked example: locking down Claude Code sign-in

An administrator wants developers to sign in to Claude Code with claude.ai accounts that belong to the company's organization. She sets two keys in managed settings, the policy that takes precedence over developer configuration, and then works through where each one applies.

**Method.** `forceLoginMethod` restricts login to one method. The restriction covers the VS Code extension, the Agent SDK, `claude setup-token`, and `/install-github-app`. She notes one gap: a `claudeai` or `console` value can't be relied on to block other logins at the terminal's interactive login screen, which appears through `/login` or first-run onboarding.

**Organization.** `forceLoginOrgUUID` limits claude.ai logins to her organization in the terminal, the VS Code extension, and the Agent SDK. She doesn't count on it to restrict the organization for Claude Console logins, and Claude Code doesn't check it for gateway sign-in.

**Older installs.** Before v2.1.212, only terminal logins applied either key.

**First ticket.** A developer who authenticates with `ANTHROPIC_API_KEY` reports that Claude Code stops at startup. That is expected: with either key set, sessions authenticated by `ANTHROPIC_API_KEY`, `ANTHROPIC_AUTH_TOKEN`, or `apiKeyHelper` are blocked at startup.

**Second ticket.** A teammate's cloud provider session still runs. The login keys leave such sessions alone unless one of those three credentials, or an API key saved by an earlier Claude Console login, is also present. To limit which API providers a machine may use, she adds `allowedProviders`. That key is set in endpoint-managed settings and requires Claude Code v2.1.285 or later.